Code Mode, an experimental feature, was announced as coming to the Code tab of Claude Desktop in a notice dated 2026-12-02. It would stay off for anyone who didn't turn it on. To keep it off for an organization, administrators were to deploy a setting before computers updated. For Claude account sign-ins, that was `CLAUDE_CODE_EXPERIMENTAL_CODE_MODE` set to `0` in Claude Code managed settings, which also turned Code Mode off in the terminal. For deployments with a third-party provider, it was `REPL` added to `disabledBuiltinTools`. Organizations with both needed both.